**Q: We're rolling the scan-plugins workflow out to a bunch of repos and not all of them have Anthropic credentials yet. What auth does it need, and will the repos without any just break?**

They won't break. The scan-plugins action in anthropics/claude-plugins-community is bot-free and needs only Anthropic API auth, in one of two forms. The first is an `ANTHROPIC_API_KEY` secret. The second is Workload Identity Federation, set through inputs such as `anthropic-federation-rule-id`, which exchanges the calling job's GitHub OIDC token for a short-lived access token, so no static key is stored. That path needs `id-token: write` on the job. Set one or the other, not both. When neither is set, the AI review skips gracefully, so you can add the workflow everywhere and roll auth out incrementally.

```yaml
        with:
          anthropic-federation-rule-id: fdrl_...
          anthropic-organization-id: <org-uuid>
          anthropic-service-account-id: svac_...
```